Aisha teaches an evening coding class and projects her terminal on the wall. While Claude Code works, a small animated indicator shows a word describing its activity, and she would like those words to match her class's running jokes about baking.

That indicator is the spinner, and its words can be customized. Claude Code 2.1.23, released January 29, 2026, added a setting named `spinnerVerbs` for customizing spinner verbs. Aisha uses `spinnerVerbs` in her Claude Code settings to customize the words, on version 2.1.23 or later.

It is separate from the tips shown with the spinner. Those got their own setting, `spinnerTipsOverride`, in Claude Code 2.1.45 on February 17, 2026. For the verbs themselves, `spinnerVerbs` is the setting she wants.